A public relations agency monitors press coverage with a tool that scrapes article text from outside websites. Claude calls it from a script, and a later step builds a shell command around each headline. One day a scraped headline contains something that looks like a command.

The agency is using programmatic tool calling on the Claude API, where Claude writes code that calls user-defined tools inside a code execution container (tool version `code_execution_20260120` or later). Results reach that environment as strings, and a string can carry anything, including code snippets or executable commands. Code injection becomes a risk when two things meet: the tool relays data from external sources or user input, and its output is then interpreted or run as code. This scraper meets both conditions, so the developer validates what the tool returns before the script uses it.